`/reload-plugins` is a command you run inside a Claude Code session to load changes made to a plugin's files during that session. It fits the development loop for a plugin loaded for one session, for example with `claude --plugin-dir ./my-first-plugin`. Edit a file such as the plugin's `skills/hello/SKILL.md`, then enter:

```text
/reload-plugins
```